`anthropic-ratelimit-*` headers can mislead on a 429 raised by the second request budget of the Compliance API's remote session endpoints, which cover sessions run in the cloud. Any such headers on that response describe the shared limit of 600 requests per minute per parent organization, not the budget that refused the call. Its `retry-after` header is always `1`, a minimum wait and not the actual reset time, so back off exponentially on repeats.